**Legacy analytics reports (Claude API)**

Get Token Usage Over Time, Get Per-User Token Usage, Get Cost Over Time and Get Per-User Cost are four organization analytics endpoints that the beta Claude API reference labels `[Legacy]`. Every one of them works across a date range. The first two report tokens, over time and per user, and the last two report cost in USD, again over time and per user.

```
GET /v1/organizations/analytics/usage_report
GET /v1/organizations/analytics/user_usage_report
GET /v1/organizations/analytics/cost_report
GET /v1/organizations/analytics/user_cost_report
```